**`bun run dev` in the Email Agent Demo**

`bun run dev` starts Anthropic's Email Agent Demo, the sample email client powered by Claude and the Claude Code SDK. The npm equivalent is `npm run dev`. It is run after dependencies are installed and credentials are configured in the `.env` environment file. Once the application is running, it is opened in a browser at `http://localhost:3000`. The demo is for local development only.

```bash
bun run dev
# or npm run dev
```